The `oss-review` skill in the ip-legal plugin of Anthropic's claude-for-legal repository calls the deployment model "the single most important input after the license list." Its reasoning is that one library carries different obligations depending on how the software is delivered. Claude asks which of four models applies: SaaS / hosted service, where users access it over a network and nothing ships to them; distributed binary; internal only; or embedded / firmware. The skill also tells Claude to flag the deployment model in the output memo.